**A revived teammate is missing its tools and instructions**

In Claude Code's experimental agent teams, enabled with `CLAUDE_CODE_EXPERIMENTAL_AGENT_TEAMS=1`, an in-process teammate that stopped and was brought back may return stripped of its role. It holds just the tools that Claude Code gives all in-process teammates, and its subagent definition's tools and instructions are absent. This happens when the definition came from a project's `.claude/agents/` directory or an `--add-dir` directory and the folder holding the agent file hasn't been trusted. The requirement is trust in that exact folder, since a trusted parent folder isn't enough.